A developer asks Claude Sonnet 5 to sort support tickets into categories and privately hopes for suggested replies too. Since the prompt never requested replies, the model does not infer that request. For a pipeline that expects predictable output, this is an advantage, and it also helps with structured extraction and with Claude API integrations whose prompts have been tuned with care. The trait behind it is Claude Sonnet 5's literalism, and precision is its main benefit.